`AskUserQuestion` is not guaranteed to be present in every session. The tool, which presents a user with questions and concrete options, can be unavailable, with headless runs as the typical case. Any workflow that collects decisions through it needs another path. The claude-api skill's `latency-optimize` workflow for Claude API applications has one: it falls back to asking one short question at a time, and if the user said not to wait, the agent states its assumption and carries on.